**"DIS Standard" in the Claude Help Center: what's DIS?**

It is short for Digital Industry Standard. The abbreviation appears in the title of the Claude Help Center article "Report a Concern: Australian DIS Standard compliance", where it refers to the standard against which people in Australia can question Anthropic's compliance. So when you see "DIS Standard" alongside Anthropic and Australia, read it as the Digital Industry Standard. Users in Australia who have a concern about whether Anthropic complies with it can report that concern through the link the article provides.